**Decision guide: running Claude Haiku 5.5 on your platform**

Anthropic introduced Claude Haiku 5.5 (`claude-haiku-5-5`) as its new small model and said that it beats every small model the company had previously shipped on price, speed and capability. Three questions help in planning a deployment.

**Is the model offered where you build?** It is if you use one of these five: the Claude API, Claude Platform on AWS, Claude in Amazon Bedrock, Claude on Google Cloud or Claude in Microsoft Foundry. Claude Platform on AWS and Claude in Amazon Bedrock are listed as separate offerings.

**Does your work fit the model's limits?** The context window, meaning the amount of text the model can work with at once, is 1M tokens. Output runs to 128K tokens. A task that needs more than either limit will not fit in a single request.

**Does your code use the computer tool version `computer_20250124`?** If so, it has to change, because that version returns a 400 error on Claude Haiku 5.5. The replacement depends on the platform:

- If you call the Claude API, use `computer_toolset_20260801`.
- If you run on Google Cloud, also use `computer_toolset_20260801`.
- If you run on Amazon Bedrock, use `computer_20251124`.

A team that serves Claude Haiku 5.5 through both the Claude API and Amazon Bedrock therefore uses a different identifier on each. Anthropic's changelog entry for the model names replacements for those three platforms only.